**Looking up participants and QoS in a Zoom Video SDK session**

One participant's QoS (quality of service) data in a Zoom Video SDK session comes from `GET /videosdk/sessions/{sessionId}/users/{userId}/qos` (`sessionUserQOS`). Dropping the user ID gives `GET /videosdk/sessions/{sessionId}/users/qos` (`sessionUsersQOS`), which lists QoS across the session's users. Sharing/recording details are at `GET /videosdk/sessions/{sessionId}/users/sharing` (`sessionParticipantShare`), and the plain user list is `GET /videosdk/sessions/{sessionId}/users`, named `sessionUsers` in the partner-built Zoom plugin's reference.